**How does the Claude Code base action manage to do several things when I add it to my workflow? What kind of action is it?**

It follows the composite action pattern, which the Claude Code base action uses to orchestrate multiple steps. The base action's CLAUDE.md in anthropics/claude-code-action names this as one of its key design patterns. The steps are written in `action.yml`, the action definition file, which defines the composite action steps along with the inputs and outputs. To see which steps the action orchestrates when it installs and runs Claude Code in a GitHub workflow, `action.yml` is the file to open.